An engineer building internal tools has a ticket saying the company's Zoom bot should handle links that people share, and the ticket uses the word "unfurl." She searches the message paths under `/im/chat/messages` and finds nothing that matches.

The operation lives on a different path. In the Zoom Chatbot API, the operation summarized as "Link Unfurls" is a POST request with the operation ID `unfurlingLink`:

```
POST /im/chat/users/{userId}/unfurls/{triggerId}
```

The Zoom plugin for Claude records it in the chatbot.md file of its rest-api skill, under the same "Chatbot Messages" tag as send, edit and delete. The path begins with `/im/chat/users/` and has two placeholders to fill, `{userId}` and `{triggerId}`. She prefixes it with the base URL `https://api.zoom.us/v2`, and she looks up the exact scopes on the Zoom API Hub operation page before writing the code.